# Worked example: firewall rules for a self-hosted Agent Proxy on a cloud VM

A platform team runs Claude Code's self-hosted Agent Proxy on one VM. The proxy uses an AWS cloud identity, AWS Secrets Manager, and one OAuth 2.0 client credential. Sessions need an internal package host on a private address.

| Direction | Target | Rule |
| :- | :- | :- |
| Inbound | Listener, from runners | Allow |
| Inbound | Listener, from any other client | Block |
| Outbound | Admin, production, and runner networks; cluster control plane | Block new connections |
| Outbound | Everything else | Open |

Had the team placed a TLS terminator in front, the inbound rows would apply to it. Outbound stays open because Claude Tag bundles, rather than the firewall, decide which hosts sessions reach beyond the Anthropic hosts allowed by default.

The third row exists because the proxy connects to private address ranges. That behavior lets sessions call the package host, and it would also expose internal ranges that sessions have no use for. A cloud or platform metadata address that isn't link-local belongs in that row too, unless the proxy's cloud identity needs it.

Certain destinations are refused by the proxy itself. It doesn't send session requests to loopback on its machine, to link-local or known cloud metadata addresses, or to special-purpose ranges such as `198.18.0.0/15`, NAT64, 6to4, and Teredo.

Last, the team confirms that the blocks spare the proxy's outbound paths and its cloud credentials endpoint, and that AWS STS, Secrets Manager, and the OAuth token URL are reachable. JWT bearer credentials would need their services allowed in the same way. On Google Cloud, the list would include its token hosts and `secretmanager.googleapis.com`, plus `oauth2.googleapis.com` for a service account key from a secret reference.